# Lecture notes: thinking on Claude Mythos and Claude Fable models

**Availability.** Thinking is a stable feature of Claude Platform. That status covers the Claude API, Microsoft Foundry, Claude Platform on AWS, Amazon Bedrock, Amazon Bedrock (bedrock-runtime), and both the Google managed and Anthropic managed Claude Models on Google Cloud. It has ZDR (zero data retention) eligibility, subject to restrictions on Covered Models.

**The numbered models.** Claude Mythos 5, Mythos 5.1, Mythos 5.2, Fable 5, Fable 5.1, and Fable 5.2 offer adaptive thinking alone, in which Claude determines whether and how much to think. In a Messages API request, the `thinking` types `"disabled"`, `"enabled"`, and `"between_tools"` all return a 400 error. Claude Opus 5.5, Opus 5.6, and Sonnet 5.6 behave identically.

**The exception.** Claude Mythos Preview is also adaptive by default and rejects `"disabled"` with a 400 error, but it accepts `"enabled"`, the deprecated extended thinking mode with a token budget. When both modes are available, choose `"adaptive"`. Claude Opus 4.6 and Sonnet 4.6 fall under the same advice, though they start with thinking off and accept `"disabled"`.

**Why send the field at all?** On a model that thinks by default, a lone `{"type": "adaptive"}` matches an omitted field in behavior and in caching. It becomes useful as a carrier for the two fields that `"adaptive"` accepts, `display` and `block_binding`:

```json
{
  "model": "claude-fable-5-2",
  "thinking": {"type": "adaptive", "display": "summarized"}
}
```

`display` chooses the text inside thinking blocks. `block_binding` belongs to preserved thinking and requires the `thinking-binding-controls-2026-08-01` beta. Type `"enabled"` takes those two fields as well, plus a mandatory `budget_tokens`, whereas `"disabled"` and `"between_tools"` take nothing beyond `type`.